`session.status_terminated` and `session.deleted` mark different endings for a Claude Managed Agents (beta) session. The terminated event follows when the session is archived or runs into an unrecoverable error. The deleted event follows a deletion. It also ends any event stream that is active at that moment, and the session emits nothing afterward.